# Decision Guide: Reaching a Private MCP Server from Claude

Your organization hosts a Model Context Protocol (MCP) server on a private network and wants Claude to use it. A custom connector can't reach it as it stands. Without an MCP tunnel, the remote server must be reachable over the public internet from Anthropic's IP ranges, and a VPN, a firewall block, or a private corporate network stops the connection even when employees can reach the server themselves.

**Can you accept inbound connections from Anthropic?**
Add Anthropic's IP addresses to your firewall's allowlist. Connections from Claude can then get through to the server.

**Would you rather not open inbound ports?**
Use an MCP tunnel, which takes the place of allowlisting. Three conditions apply:

- Tunnels are offered on Enterprise plans.
- HIPAA-ready organizations can't use them.
- Access comes from contacting your Anthropic account team.

**Does the work need your own computer's network?**
Consider a local MCP server, configured in Claude Desktop through `claude_desktop_config.json`. This mechanism is separate from custom connectors, and it does use your local network. Its reach is narrower:

| Where you work | Local MCP server available? |
|---|---|
| Claude Desktop | Yes |
| Cowork session running locally on your device | Yes |
| Cowork session running in the cloud | No |
| claude.ai | No |

An organization whose members work in claude.ai therefore has to choose between allowlisting and, on an eligible Enterprise plan, a tunnel.